**Q: Why can't Claude see the tab in my spreadsheet that's hooked up to BigQuery? It handles the other tabs without trouble.**

That tab is a Connected Sheets tab, which shows live BigQuery data. In Google Sheets, Claude for Google Workspace (the beta Claude sidebar) cannot read or edit Connected Sheets tabs.

The workaround is to bring the data into an ordinary tab first. Use Data, Data connectors, Extract to pull the rows into a regular tab, then ask Claude to work from that one. With the rows extracted, you can make the usual Sheets requests, such as cleaning up the data or writing and fixing formulas.